The path in `ANTHROPIC_IDENTITY_TOKEN_FILE` is read afresh by the Anthropic SDK on every Workload Identity Federation exchange, the call that trades an identity provider's JWT for an Anthropic token. A projected token that rotates on disk is therefore always current when the SDK submits it.

```bash
export ANTHROPIC_IDENTITY_TOKEN_FILE="/var/run/secrets/anthropic.com/token"
```

Its counterpart, `ANTHROPIC_IDENTITY_TOKEN`, contains no path. It carries the JWT itself as a string and suits platforms that inject the token as an environment variable. One of the two is required.